**Q: We already have `allowManagedPermissionRulesOnly` turned on in managed settings. That covers our MCP allowlist too, right?**

It doesn't. The two Claude Code keys have similar names and separate jobs. `allowManagedPermissionRulesOnly` governs permission rules, and setting it doesn't enforce the MCP allowlist. The key that restricts the MCP allowlist to managed settings is `allowManagedMcpServersOnly`. Set it to `true` alongside `allowedMcpServers` in a managed settings source:

```json
{
  "allowedMcpServers": [
    { "serverUrl": "https://mcp.example.com/*" }
  ],
  "allowManagedMcpServersOnly": true
}
```

Until `allowManagedMcpServersOnly` is on, users can still broaden `allowedMcpServers` from any settings file, including `~/.claude/settings.json`, whatever value the permission rules key has.